**Runner quits immediately with `cannot create or write to base directory`. Why?**

The Claude Code self-hosted runner (public beta, Team and Enterprise plans) creates its base directory at startup and exits with that message when it can't create or write to it. This directory holds repository checkouts and per-session working directories. It defaults to `/workspace`; change it with `--base-dir <path>` or `SELF_HOSTED_RUNNER_BASE_DIR`. Give the runner write access to the path or its parent, and use the same value on every runner in the environment.

Before v2.1.225, the directory was created when the first session started, so an unusable path failed sessions instead of startup. Windows, an unsupported runner host, has no default: the runner exits at startup unless the flag or variable is set.